**Questions and answers: how ideas reach the product at Clay, Omni and Heidi**

These answers draw on "The Claude Code guide for startups," dated August 20, 2026.

*Whom does Clay hire, and why?*
Kareem Amin, Clay's co-founder and CEO, said the company's take is that "every role is becoming an engineering role because you can build software for it." For that reason Clay hires tinkerers who are interested in building.

*How does a prototype at Clay get onto the roadmap?*
The guide reports that Clay runs quarterly reviews in which prototypes are considered and can enter the formal roadmap. One example came from a go-to-market team member, who built an autonomous agent. It visits websites, fills out their lead-capture forms, times how long a response takes, rates the experience and produces a performance report.

*Where do prototypes surface at Omni?*
Omni has a Slack channel dedicated to prototypes generated with Claude. Everyone contributes, including senior technical staff.

*Do Omni's engineers meet customers?*
Yes. Omni pairs the guide's "everyone ships" principle with its corollary, "everyone talks with customers." Co-founder and CTO Chris Merrick said that engineers don't naturally gravitate toward customer calls, but Omni deliberately puts them in front of customers because doing so closes the feedback loop faster.

*What was the "broken telephone problem" at Heidi?*
Dr. Thomas Kelly, Heidi's co-founder and CEO, used the phrase for an idea handed from its originator to a product manager, then a designer, then an engineer, losing its essence on the way and taking weeks to ship. He said Claude Code collapses the chain: whoever understands the problem can ship a pull request, calling on designers and engineers where their expertise matters.